**Q: I'm developing several Claude Code plugins side by side in one directory. Can I load the whole lot at once, and do I need to restart when I add another?**

You can load them together. Claude Code 2.1.265 (September 8, 2026) added support for pointing `--plugin-dir` at a folder of plugins:

```bash
claude --plugin-dir ./my-plugins
```

Here `./my-plugins` stands for the parent folder. Each child folder that has a manifest loads as a plugin, so confirm every plugin folder contains one.

Restarting isn't needed when the set of folders changes. The same release made Claude Code pick up children that are added or removed while it is running, so a new plugin folder placed in the parent mid-session gets noticed.